# Troubleshooting custom tool loops in Python Managed Agents clients

These entries cover Claude Managed Agents clients on the `anthropic` Python SDK. The "reference loop" is the reference custom tool loop, which rebuilds call state from session events. The "simple loop" is one pass over `client.beta.sessions.events.stream(session.id)` that branches on `evaluated_permission`.

**The reference loop exits the moment it starts.** It begins by reading the session history and quits at once when the last turn there is over. Check the order of operations: the `user.message` has to go out before the loop is launched. Code ported from the simple loop often keeps the old order, in which the stream is opened ahead of the message.

**A tool executed twice around a crash.** This is expected with the reference loop. Any tool that was mid-run when the process died is run again on restart, so the fix belongs in the tool: make it safe to repeat.

**An approval prompt closed without the user answering.** The reference loop accepts whichever `user.tool_confirmation` for the call was processed first, from any sender. Another client, or a previous run of your own process, may have approved it, and an allow closes an open prompt.

**A built-in or MCP tool call stays paused.** The simple loop matches custom tool calls only. Add an `ask` branch that answers built-in and MCP calls waiting for approval.

**The reference loop doesn't work in an older environment.** Confirm Python 3.11 or newer and `anthropic` 2.19.0 or newer. Releases before 2.19.0 lack permission policies on custom tools.